Which memories would my workers have deleted? For self-hosted Claude Managed Agents sandboxes (beta), you can answer that from logs while the memory store keeps those memories. An SDK worker can run the same deletion checks as enabled mode and record the outcome instead of acting on it, which is useful before you trust the enabled mode. Set the `EnvironmentWorker` deletion option (`memory_sync_deletions` in Python, `memorySyncDeletions` in TypeScript, `MemorySyncDeletions` in Go) to `"log_only"`, or in Go to `environments.MemorySyncDeletionsLogOnly`.